Maximum request size and maximum pages per request are the two numeric limits on PDF requests to Claude. The size limit is 128 MB on the first-party Claude API, and it varies by platform. The page limit is 600, dropping to 100 when the context window of the request is under 1M tokens. Neither limit is measured per file. Each one applies to the entire request payload, so any other content sent alongside the PDFs counts too.